A person asking for a draft to their study group on an Android phone sees no permission prompt, since the text is handed to the messaging or email app through Android's sharing system. The same person cannot have an inbox or an old message thread read through this feature, because existing messages and emails are not accessed. Writing new content is the full extent of what Claude for Android does with messages and email.